**Q: I'm new to running my own business and a few customers haven't paid me yet. Can Claude help me see who owes what in Zoho Books?**

It can, once you connect Zoho Books to Claude through the Zoho Books plugin in the Claude marketplace. Money that customers still owe you is called receivables, and tracking receivables is one of the plugin's listed features. You can see your unpaid invoices, your overdue invoices and your outstanding balances by asking in the chat. Claude can also draft a payment reminder for each customer, so you have a separate message for every customer who still owes you.